**Q: Why put a regulated function's members in their own Claude Enterprise group? Seems like extra admin work.**

The reason is the union rule, which applies to the roles that members get through groups. When a regulated function's members sit in their own group, the union rule gives them nothing broader than that group's role.

Claude Academy's example company, Pluto, does this for its regulated Payments & Trust function with a dedicated payments-eng group. The group isolates the function's settings without a second organization. It also gives the other rollout decisions something to attach to, because settings such as read-only connectors and a group spend cap attach to the groups that the Structure decision defines.